Authority is the third ranking factor, at a weight of 20%, in the source ranking used by the discover-brand skill of Tribe AI's Brand Voice plugin. It treats higher organizational authority as a sign of more trustworthy brand definitions. Material authored by the official brand team or the C-suite scores 1.0, marketing leadership scores 0.7, team leads or senior ICs (individual contributors) score 0.4, and an individual contributor or unknown author scores 0.2.